A shipping insurer's reporting tool enriches event rows with plugin and marketplace details. Most lookups succeed, but the job halts when one event names a marketplace missing from its table.

The join itself is sound. Plugin, version, and marketplace IDs in plugin-related events on the Compliance API Activity Feed are identical to those the Plugins API for Claude Enterprise returns, so no translation is needed.

The feed can, however, mention a marketplace that `GET /v1/organizations/plugin_marketplaces` does not list. A marketplace of plugins that Anthropic publishes is one example. The tool should keep such a row with its raw marketplace ID and continue.

Two fields need separate handling. `plugin_installation_preference_updated` identifies its plugin by `name` and `marketplace_id`, and `plugin_version` in `claude_plugin_security_scan_completed` is not a version ID.